A tabletop-gaming site runs a dozen game-master agents, built at different times, that each run rules questions past a second model. One developer wants a short script that swaps that second model everywhere by sending just the field that changes.

Whether that is safe differs from agent to agent. In Claude Managed Agents (beta), the second model is called the advisor, and it is set in the agent's `multiagent` block. The script should retrieve each agent and read the block's `type` before building the update.

For `multiagent_20261001`, send only the block's `type` and its `advisor` setting, and the agent keeps the block's other settings. For `coordinator`, a partial block puts each omitted setting back to its default, so the whole retrieved block has to be sent. In both cases the advisor and the agent's model must form a valid pair, or the API returns a 400 error.